Two customers run the same document-editing agent. One deployment sits in a Claude API organization with zero data retention (ZDR), the other in one with HIPAA readiness. The maintainer wants a single design in place of two forks.

Six building blocks on `/v1/messages` are eligible for both ZDR (Legacy ZDR and Enterprise Frontier Safeguards, or EFS ZDR, which is in beta) and HIPAA readiness:

- standard Messages API calls
- the 1M token context window
- fine-grained tool streaming
- the bash tool (`bash`)
- the text editor tool (`text_editor`)
- the memory tool (`memory`)

An agent limited to these can read long documents, edit files, run commands and keep notes under either arrangement. Anything added later needs its own check in the feature eligibility table, because the two arrangements cover different feature sets.